**Integrity rules for `requestState`**

`requestState`, the opaque string that an MCP server hands out and a client echoes back in Multi Round-Trip Requests (2026-07-28 specification), MUST be treated as attacker-controlled input when it arrives in a client request. If it influences authorization, resource access or business logic, the server MUST protect its integrity, for example with HMAC or AEAD, and MUST reject any state that fails verification. The server MAY skip integrity protection only when tampering can cause nothing worse than a failed request.